Nothing appeared when a developer of a sports-league fixtures agent asked the `ant` CLI for a browser view of her session. The terminal printed an address, but no viewer followed.

For `ant beta:sessions connect --web` (CLI 1.32.0 or later), there are three fixes to try in order, all on the machine running the CLI. First, she pastes the printed URL into a browser's address bar within 2 minutes of its printing. Second, if that fails or the time has passed, she presses Ctrl+C, reruns with `--no-browser` and pastes the new URL:

```bash
ant beta:sessions connect sesn_011CZkZAtmR3yMPDzynEDxu7 --web --no-browser
```

Third, if the new URL fails too, she presses Ctrl+C and runs the command without `--web` to follow the Claude Managed Agents session in the terminal view. A machine with no browser goes straight to that last step, because the local server accepts no connections from other machines.